**Q: Can Claude Tag transcripts replace our Slack archive?**

We're a Claude Enterprise org and already export Claude Tag sessions through the Compliance API. I was hoping that would give us everything posted in those channels, so we could maintain one export instead of two.

**A:** No, keep the Slack history. Claude doesn't receive every Slack post, so a Claude Tag session transcript isn't a full record of the channel. The transcript, returned by the remote session endpoints, is the sequence of user prompts, assistant responses, and tool calls and results in one conversation with Claude. A post that never reached Claude isn't part of that conversation. If you need every post, your own Slack history is the record to retain alongside the Compliance API export.